**Is client-side refusal handling ever worth writing?**

*An architect reviewing a design doc:* A colleague proposed our own code for resending declined Claude API requests. I thought that was only for models lacking server-side fallback. Am I missing a case?

*Answer:* You're missing one. Two situations call for a retry that you write yourself. The first is the one you named: the model has no server-side fallback, which is true of Claude Haiku 5.5 (`claude-haiku-5-5`). The second is a need for custom logic, and it is a sufficient reason by itself. Ask your colleague which of the two applies. In both cases the code watches for `stop_reason: "refusal"`, sends the request to a second model, and keeps the conversation on that model afterward.